**Driving the iOS Simulator with computer use**

Computer use in the Claude Code CLI can operate the iOS Simulator directly, so no XCTest code has to be written. For example:

```text
Open the iOS Simulator, launch the app, tap through the onboarding
screens, and tell me if any screen takes more than a second to load.
```

Sent in the Desktop app, this same prompt makes Claude open the iOS Simulator pane. In the CLI, computer use needs macOS 14 or later and an interactive session. It is offered on Pro, Max, and Ultra plans and in public beta on Team and Enterprise.